To let Claude query the team's issue tracker, a developer named Wren committed the tool server configuration to the repository so that it would travel with the code. When Wren asks Claude in Slack to pull up open bugs, the tracker is out of reach.

Claude Tag, Anthropic's Slack app, does not load MCP servers from `.mcp.json`, and checking that file into the repository doesn't change this. A session reaches external services only through connections, which an admin sets for the channel. Each connection holds the credentials for its service. Editing or recommitting `.mcp.json` won't help Wren. The fix is to ask an admin to add a connection to the issue tracker for the channel, after which every session in that channel can use it.